**Every example I've read uses `/workspace`. Is that path mandatory when self-hosting?**

No, it's a convention in the examples. The self-hosted samples for Claude Managed Agents (beta) use `/workspace` as the working directory, and Anthropic's cloud sandboxes keep skills and repositories there. A self-hosted worker neither requires it nor falls back to it. With no setting, the worker uses the current directory.

To choose a directory, pass `--workdir` to the `ant` CLI worker, or set `workdir` (`Workdir` in Go) in the SDK. The directory given to `--workdir` must exist before the worker starts. On macOS, the read-only root volume stops `mkdir` from creating `/workspace`, so pick a writable folder there.

One follow-up step applies to any working directory other than `/workspace`: update your agent's system prompt so that Claude can locate the skill files.